"Where Your Practice Actually Sits" is the exercise in the Claude Academy lesson "AI roles as Delegation outcomes", from the course "AI Fluency for Creative Work". It has two steps in a fixed order. First, learners map where AI actually shows up in their practice. After that, they rehearse how a boundary could quietly be crossed.